Deep into a long chat, a home-renovation estimator built on the Claude API pulls lumber prices through a tool. From that point, the developer wants Claude to quote every figure per square metre. Her workaround tacks the rule onto the price data, and Claude starts asking the homeowner to confirm it.

The price data travels in a `tool_result` block, which returns a tool's output to Claude. Claude is trained to treat instructions inside that content as potentially untrusted third-party content, so the rule has to be delivered outside it.

One way is a mid-conversation system message, a system message sent partway through the conversation. It is available only on supported models, so she has to check that her Claude model is one of them. If it isn't, the rule can go in a `user` turn after the `tool_result` block. Either way, the tool result keeps just the prices.